**`~/.claude/plugins/cache/` after an uninstall**

`~/.claude/plugins/cache/` is where Claude Code keeps plugin files, and uninstalling a plugin doesn't empty it at once. The files stay on disk for at least 14 days before a background sweep removes them. One exception applies: after you uninstall your last plugin, orphaned directories remain until you install another. For immediate deletion, remove the plugin's directory at `~/.claude/plugins/cache/<marketplace>/<plugin>/` yourself.